**I set `enabled` to `false` on a channel, so Claude will stay off after I remove it from Claude Tag. Correct?**

Not necessarily. Removal deletes that setting, and the channel then inherits whether Claude is on. Check before you delete.

In the Claude Tag API (beta, Claude Enterprise only), call List Slack Workspaces with `include_inherited` set to `true`. The parameter is `includeInherited` in Java and PHP, and `IncludeInherited` in C# and Go. Find the channel's workspace. If its `enabled` setting (`Enabled` in C# and Go) is `true`, removal would turn Claude back on, so keep the channel.

For a channel shared across an Enterprise Grid, this check isn't enough. If Claude must stay off there, keep the channel and limit Claude in it.